`end_running_calls()`, from Anthropic's Python async tool loop tutorial for the Claude Messages API, closes background tool calls once the loop stops. Here `take_finished(0)` collects final results that were not sent, `running` holds the open call IDs, `packages` maps each ID to a package name, and `add_results` stores results in the history.

```python
def end_running_calls() -> None:
    unsent = take_finished(0)
    stopped_text = (
        "This tool call was stopped before it finished. Its outcome is unknown."
    )
    for tool_use_id in running:
        unsent.append(
            {
                "type": "tool_result",
                "tool_use_id": tool_use_id,
                "content": f"{packages[tool_use_id]}: {stopped_text}",
                "status": "failed",
            }
        )
    running.clear()
    packages.clear()
    stop.set()
    executor.shutdown(wait=False, cancel_futures=True)
    if unsent:
        add_results(unsent)
```